For a school's gradebook tool, an agent must read teachers' Excel files, compute averages, draw a chart and produce a Word report. The developer is choosing which interpreter to name in the agent's instructions and leans toward the newest. In a cloud sandbox of Claude Managed Agents (beta), the Linux container used by `cloud` environments, the default is the better fit. Common Python libraries are installed only for `python3`, which is Python 3.11, and not for 3.10, 3.12 or 3.13.

The default interpreter includes NumPy, pandas and Matplotlib for data, and openpyxl, python-docx, python-pptx and pypdf for documents. This script needs no installation when run as `python3 grades.py`:

```python
import openpyxl
import pandas
import matplotlib
```

Running it with `python3.12` or another non-default command means working without that pre-installed set.